Dmitri, an IT administrator at a university press, wants Claude token usage split by both the cost-code label on each claude.ai Project and each RBAC (role-based access control) group. He is drafting one query that does both.

The Claude API's beta endpoint `GET /v1/organizations/analytics/usage` does not allow that pairing. Grouping by a tag, such as `tags.claude_project[cost_code]`, cannot be combined with `group_by[]=rbac_group_id` or with the `rbac_group_ids[]` filter, so Dmitri needs separate requests. Tag grouping also carries the same date-range limits as the `claude_project_id` field: the limit can be lower than 31 days, and `ending_at` can be required.

The key matters too. A request that groups by a tag gets a 400 when it uses a parent organization's API key, or where the organization can't use these tags. Any call needs the `read:analytics` scope or an Admin API key, and HIPAA-readiness organizations get a 400.